A developer at a solar installation company added the scheduling service's key so that Claude could check crew calendars from Slack. The request succeeded, and she marked the task done. Later she noticed that the key she had pasted was missing its last character.

A successful create says nothing about whether the key works. When a credential is added to a Claude Tag Bundle, which holds credentials for outside services, the Claude Tag API (beta, Claude Enterprise organizations only) doesn't try the secret against the service.

The test happens in Slack. She waits about a minute after adding the credential. Then, in a channel where the Bundle is attached, she asks Claude to use the service, for example to fetch tomorrow's crew schedule. She adds that step to her setup routine for each new credential.